"Where do I register the instruction, and how do I delete it afterward?" asks a developer who is building a museum audio-guide chatbot on the Claude API with Claude Sonnet 5.5. The bot should switch to child-friendly wording once a family ticket is scanned.

A mid-conversation system message handles the switch, and it lives in the request itself. The feature is a request-shape capability of the Messages API: a `role: "system"` entry in `messages`.

```json
"messages": [
  {"role": "user", "content": "Tell me about this painting."},
  {"role": "system", "content": "A family ticket was scanned. Use child-friendly wording."}
]
```

The entry flows through the standard inference path, and nothing is stored server-side after the response. The feature is eligible for zero data retention, although that eligibility carries restrictions for Covered Models. Claude treats system content as operator instructions, so raw tool output, retrieved documents and web content should stay in `tool_result` blocks.